Priya maintains a nightly data pipeline and keeps a sticky note with two export lines that she pastes into every new terminal. Her company routes Claude Code through an LLM gateway, a proxy between Claude Code and the model provider, and she wants her background agents to use it too.

The fix is the `env` block of a Claude Code settings file, which keeps the configuration across sessions and applies it to background agents:

```json
{
  "env": {
    "ANTHROPIC_BASE_URL": "https://llm-gateway.example.com",
    "ANTHROPIC_AUTH_TOKEN": "sk-gateway-key"
  }
}
```

The block is identical in `~/.claude/settings.json`, which covers all her projects, and in `.claude/settings.local.json`, which covers one and must be gitignored first if she creates it by hand. Priya must keep the credential out of a project's `.claude/settings.json`, because that file is committed and shared with everyone who clones the repository.